Ski season is close, and a resort's developer has Claude Fable 5 updating lift-pass prices by clicking through a desktop point-of-sale program. He plans to try Claude Fable 5.1 next. Meanwhile, a sister resort wants a copy of the helper on its own cloud, and he needs to know which clouds are safe answers.

The helper depends on the computer use tool, which lets Claude take screenshots and operate the mouse and keyboard. Fable 5.1 and Fable 5 share one platform list for it, with status available: the Claude API, Claude Models on Google Cloud (Anthropic managed and Google managed), Microsoft Foundry (hosted on Anthropic), Amazon Bedrock, Amazon Bedrock (bedrock-runtime) and Claude Platform on AWS. The single gap is Microsoft Foundry (hosted on Azure), which lists neither model. If the sister resort says "Foundry," he must ask which hosting option it means.